Compaction on demand and batch processing are fully incompatible with async tools, the Claude Messages API feature for answering a slow custom tool call with `status: "running"` and sending its result later. Five other features aren't ruled out but have limits when used alongside async tools: the `thread` field, server tools, the MCP connector, programmatic tool calling and server-side fallback. One known limit is that calls to server tools or MCP connector tools, and calls made through programmatic tool calling, can't themselves be async.